A product manager at a small agency has been asked to scope a cross-platform mobile app with built-in video, and she wants to know what kinds of apps this technology typically supports before she writes the brief. The Zoom plugin in Anthropic's knowledge-work-plugins GitHub repository, found at `partner-built/zoom-plugin`, gives her a starting list. It is a Claude plugin for planning, building and debugging Zoom integrations. Its Video SDK skill includes a Flutter guide, with a page at `skills/video-sdk/flutter/concepts/high-level-scenarios.md` that outlines four scenarios for Zoom Video SDK Flutter apps:

1. A custom mobile collaboration room
2. A telehealth or support session app
3. A live class or cohort experience
4. An event companion app

Each scenario names the features that it relies on, so she can match her client's idea to the closest of the four and note those features in the brief.